**Q: I've written plenty of Claude Code hooks, so I added `systemMessage` and `reason` to my Elicitation hook's output. Neither shows up anywhere. Does it depend on which action I return?**

It doesn't. For the `Elicitation` event, which fires when an MCP server requests user input mid-task, Claude Code discards three fields from the hook's JSON output: `reason`, `systemMessage`, and `continue`. That holds whether your `action` is `accept`, `decline`, or `cancel`, so switching actions won't make them take effect.

What does count in `hookSpecificOutput` is the `action` and, when you accept a form, the field values in `content`. You can remove the three discarded fields from your script's output without changing what the MCP server receives.